A travel-planning agent looks up flights and hotels through tools. Its developer wants it to skip the reasoning at the start of a turn but still report progress as it goes. On Claude Sonnet 5.5, the Messages API offers a thinking type for this case:

```json
{"thinking": {"type": "between_tools"}}
```

With `"between_tools"`, up-front thinking is off and progress updates come back with text. The type takes no other fields, so adding `display` to it returns a 400 error.

Two conditions apply. Claude Sonnet 5.5 is the only model that accepts the value, and every other model returns a 400 error for it. It also depends on effort, the setting for how much work goes into the whole response: it works at `low`, `medium` and `high`, and returns a 400 error at `xhigh` or `max`.